The **Import from Claude** wizard in Claude Desktop on third-party (3P) copies local sessions and doesn't move them. Local sessions are the tasks and Code sessions that step 2 finds on the machine from an earlier Claude Desktop install, or in a folder that the user adds. After the import, the original history stays where it was.